A legal-style "terms and rules" generator for board game tournaments has a watchdog that cancels the request when the stream goes quiet. It trips whenever Claude passes a long rules text to the publishing tool.

The silence can be ordinary behavior of the Claude Messages API. By default, the API holds each key and value of a tool call's `input` in a buffer until it is complete. While the model is generating a lengthy value, there might be a delay between events. When the key and value are finished, the API sends them as multiple `content_block_delta` events containing chunked partial JSON, so a pause is followed by a run of events.

The watchdog shouldn't read such a gap as a failure. If the developer wants parameter values streamed sooner, tool use supports fine-grained streaming, enabled on individual tools with `eager_input_streaming`.